Krea is a plugin listed in the Claude marketplace at claude.com/marketplace/plugins/krea. The listing describes it in one line: "Krea AI skills: generation workflows, marketing creative, product motion, and packaging design." Those four areas sum up what the plugin adds to Claude, and the page offers an "Add to Claude" option for installing it.